`k12-lesson-plan-creation` is one of the four agent skills in the anthropics/k12-teacher-skills repository, which holds the skills included with Claude for Teachers. It builds lesson plans that are classroom-ready and standards-aligned. A plan can also be aligned to the teacher's own curriculum, but that alignment is optional rather than a requirement of the skill.